The `delete` method under `client.beta.memory_stores.memories` lets a host application remove a memory, a single text file, from a Claude Managed Agents memory store (public beta). It addresses the target by the memory's ID together with the store's ID. The Python SDK sets the `agent-memory-2026-07-22` beta header automatically; adding `managed-agents-2026-04-01` to the same request returns a 400.

```python
client.beta.memory_stores.memories.delete(mem.id, memory_store_id=store.id)
```